**The `action` filter and the control alias (S1, S2)**

Before the Compliance API's Security posture daily check compares anything, two set-aside rules clean up the stored attestation activities. S1 filters on `action`: anything other than `attested`, `changed`, `renewed`, `cleared`, or `lapsed` stays out of the entire check, and every `action` value you have not seen before is flagged for review a single time. S2 is an alias: an activity for `mdm_cowork_required_organization` is treated as belonging to `mdm_chat_required_organization`.